Database administrator Ingrid wrote a Claude Code slash command that performs a dangerous operation, plus a safety check that is supposed to look at the operation first. She worries that the command might finish without the check ever running.

Her check is a PreToolUse hook that validates the operation. The testing-strategies reference in the command-development skill (plugin-dev plugin, anthropics/claude-plugins-official) covers this pairing in its Command + Hook Integration scenario, part of Level 7 integration testing. The setup is a command that triggers the hook, and the test is to invoke it:

```bash
# Command: .claude/commands/risky-operation.md
# Hook: PreToolUse that validates the operation

> /risky-operation
# Verify: Hook executes and validates before command completes
```

Ingrid confirms two things: that the hook executes at all, and that its validation happens before the command completes.